A telemetry-off value is one of the few OpenTelemetry entries that Claude Code v2.1.282 or later accepts from `env` in project or local settings. It is either `none` for `OTEL_LOGS_EXPORTER`, `OTEL_METRICS_EXPORTER`, or `OTEL_TRACES_EXPORTER`, or an off value such as `0` for `OTEL_LOG_USER_PROMPTS`, `OTEL_LOG_TOOL_CONTENT`, or `OTEL_LOG_TOOL_DETAILS`. Such a value overrides the same variable in user settings. It doesn't override one set by the environment you start Claude Code from, a `--settings` file, or managed settings.

```json
{
  "env": {
    "OTEL_LOG_USER_PROMPTS": "0"
  }
}
```